**How Claude Code reaches Slack, Jira, databases, and browsers**

To work with an outside service such as Jira or Slack, or with a database or a browser, Claude needs tools for it. In Claude Code those tools are supplied by servers, and hundreds of further integrations are offered in the same way. The open standard behind them, designed to link AI tools with external services and data sources, is the Model Context Protocol, abbreviated MCP.